An agent in Claude Managed Agents is a persistent resource rather than a parameter passed on each run. Its lifecycle is create once, run many, update in place. Setup calls `agents.create()` a single time and saves the `agent_id` in config, an environment variable or a database. Each invocation then calls `sessions.create()`, passing the ID as `agent={type:..., id: ID}`. In this Python SDK example the runtime call passes the ID as a bare value:

```python
# setup, once; store the agent's ID as AGENT_ID
agent = client.beta.agents.create(name="Assistant", model="claude-opus-5-6")

# runtime, every invocation
session = client.beta.sessions.create(
    agent=AGENT_ID,
    environment_id=ENVIRONMENT_ID,
)
```